To record that all sections of a drafted protocol exist while final concatenation is still pending, Anthropic's clinical trial protocol skill (life-sciences GitHub repository) has Claude set `protocol_status` to "sections_complete". In the same update, which follows creation of the operations file in Step 4, Claude marks `step_4_status` as "completed", extends `sections_completed`, adds a `waypoint_files` object pointing to the section files, and revises the notes. The example shows the array as:

```json
"sections_completed": [1, 2, 3, 4, 5, 6, 7, 8, 9, 10, 11, 12]
```

Every one of these edits is made in `waypoints/02_protocol_metadata.json`.